**Pinning sign-in to an issuer, by choice or by requirement**

An administrator who wants a Claude Desktop managed MCP server to sign in only at a known issuer can enter that issuer in **Authorization server**, which is optional for a plain **Bring your own client** entry. Other settings make it compulsory. Adding **Client secret**, **Client secret helper script** or **Auto-connect with your identity provider** always calls for it. Turning on **Auto-connect** or **Omit resource parameter** calls for exactly one entry in the array, with two exemptions: the entry has a **Tenant ID**, or it has the pair **Authorization URL** and **Token URL**.